Reading failed transcripts from a moving company's chat agent, a developer spots three needless handoffs to staff and drafts a one-line rule to stop them. Rerunning only those three conversations would hide the side effects. The Claude API skill's `hillclimb` command runs the full evaluation set for every proposed change, so regressions elsewhere show up.

Anthropic's first tau2-bench retail search, on September 6, 2026, tried a similar rule with Claude Sonnet 5 at `low` effort: transfer to a human only when asked. The 3 targeted cases were fixed. Ten others broke, because the model fell back on a generic "say what you can and can't do" template. The score was 71.9% on the 57 held-out tasks, under the search's floor of 43 of 57 (75.4%), so the edit was rejected and reverted.

Score the moving company's rule on every test conversation, counting breaks alongside fixes.